A maintainer has just had his fix approved for a shared CI check, and it is the first time he has shipped one. He needs to know what to do so that the repositories using the check actually receive his change.

The check is validate-plugins, the GitHub Action in anthropics/claude-plugins-community that validates Claude plugin marketplace repositories. Its RELEASING.md file gives five steps for cutting a release:

1. Merge the changes to `main`.
2. Note the merge commit SHA with `git rev-parse HEAD`.
3. Tag that SHA with a `validate-plugins/vX.Y.Z` tag and push the tags.
4. Update the "current SHA" line in the README usage block.
5. Open PRs against the consuming repos that bump their pinned SHA.

Step five matters because consumers of validate-plugins must pin to a full commit SHA. Merging alone leaves them on the commit that they already pinned.